Jonas, a consultant building a status dashboard for a publishing client, needs one column for each tool whose settings Terraform can report from an agent's toolset. He has to know how many columns to create and what to call them.

The answer is eight. The Anthropic Terraform provider (public beta) reads a Claude Managed Agents agent through the `anthropic_beta_agent` data source, and `tools.agent_toolset_20260401.configs` there is a read-only Attributes List with nested attributes for these tools:

```
bash
edit
glob
grep
read
web_fetch
web_search
write
```

Each has its own nested schema at a path such as `tools.agent_toolset_20260401.configs.grep` or `tools.agent_toolset_20260401.configs.web_search`. Jonas labels his eight columns with these exact names, keeping the underscores in `web_fetch` and `web_search`. Because the provider is a beta that may have breaking changes, his configuration could need updates later.